A person typing a message to Claude sees characters and words, and the encoding step behind the exchange typically stays hidden. Before the model processes the message, its characters are converted into a sequence of the model's smallest individual units. Those units start to matter when someone inspects exactly what goes into and comes out of the model, and they are called tokens.